Before a game studio applies to Anthropic through its localization vendor's link, the developer handling the request gets two questions from a producer: is the program a finished release, and which contract governs it? The studio uses Claude inside the vendor's translation product, and the program is Enterprise Frontier Safeguards (EFS). On the first question, EFS is in beta. On the second, it is available under the customer's agreement with Anthropic. Examples of such an agreement are the Internal use only terms, the Commercial Terms of Service (https://www.anthropic.com/legal/commercial-terms), and the Service Specific Terms (https://www.anthropic.com/legal/service-specific-terms). The developer can pass those names and addresses to whoever reviews the studio's contracts, along with the beta status, before starting the application in the Verification Portal, Anthropic's site for applying to programs.